# Questions and answers: building a two-way Claude Code channel

A channel is an MCP server that pushes events into a Claude Code session, and a two-way channel also lets Claude respond. Channels are in research preview; Team and Enterprise organizations must explicitly enable them. The code here is TypeScript with `@modelcontextprotocol/sdk`.

**How does my server push an event?**
Call `notification()` on the `Server` instance, named `mcp` here, with the channel method. This call sends a CI failure alert carrying two `meta` keys:

```ts
await mcp.notification({
  method: 'notifications/claude/channel',
  params: {
    content: 'build failed on main: https://ci.example.com/run/1234',
    meta: { severity: 'high', run_id: '1234' },
  },
})
```

**What does Claude need in order to answer?**
It needs a reply tool, which has three parts. A `tools: {}` entry in the `Server` constructor capabilities lets Claude Code discover the tool. Tool handlers define its schema and carry out the sending. An `instructions` string, also in the constructor, explains when and how Claude should call it.

**What should the instructions mention?**
They should say that replies go through the reply tool and name the inbound tag attribute to pass back. For a server named `webhook`, that can read: `'Messages arrive as <channel source="webhook" chat_id="...">. Reply with the reply tool, passing the chat_id from the tag.'`

**Can I see replies without connecting a chat platform?**
Yes. The two-way `webhook.ts` example listens on port 8788, takes inbound chat on `POST /`, and publishes outbound replies as Server-Sent Events (SSE) on `GET /events`. Run `curl -N localhost:8788/events` in a separate terminal to watch them appear live.